**My script can fetch a Claude Tag credential but gets a 400 when it tries to delete it. Why?**

Look at the credential's `read_only` field. In the Claude Tag API (beta, for Claude Enterprise organizations only), a credential in a Bundle can be marked `read_only: true`. The API still lets you read such a credential, which is why your `GET` succeeds. An update or a delete, however, returns `400` with the error code `credential_read_only`.

The way forward is outside the API: a person changes or deletes that credential in claude.ai. If your script cleans up credentials in bulk, have it skip entries where `read_only` is `true` and report their IDs so that someone can handle them there.